A volunteer running a community choir's website copies meeting numbers from invitations, spaces included, and builds the join settings from a form in which several boxes are often left empty. The embedded Zoom meeting sometimes renders badly, and he wants to know what to clean up.

The Meeting SDK runbook in the Zoom plugin (knowledge-work-plugins, Anthropic's GitHub repository) has a step on join payload hygiene, meaning the cleanliness of the values handed to the Zoom Meeting SDK join call. It says to pass only valid values and to avoid undefined optional fields, so fields from the empty boxes should be left out. The meeting number should be normalized as a string of digits, which means stripping those spaces.

If rendering issues appear, the runbook advises testing with safer default view settings. It also lists payload field hygiene among the checks for a black or blank UI.